Task budgets are a beta feature of the Claude API, and they are distinct from a token budget that an application writes into the prompt as text. Anthropic found that removing a large prompt-text budget lowered cost on Claude Fable 5.2 in coding tasks at `high` and `xhigh` effort. That testing did not include task budgets, so the result says nothing about whether the API feature should be kept or removed.